# Worked example: a sales rep's morning with Claude Tag

Dana has a 2pm call with Initech and a few free hours before it. Her team's CRM holds accounts, which are customer records, and deals, which are tracked sales prospects also known as opportunities. Salesforce and HubSpot are examples of such a CRM. She wants Claude Tag to bring that information into Slack.

First she checks what the channel is connected to:

```text
@Claude what can you access from this channel?
```

The channel has a Go-to-market connection, which is required for pulling account and deal records. Had it been absent, an admin could have added it.

Next she prepares for the call:

```text
@Claude brief me on Initech before my 2pm: account history, recent activity, and anything discussed in this channel lately.
```

The pre-call brief that Claude posts in the thread pairs two kinds of material: what is recorded in the system and what teammates have discussed in the Slack channel.

With the brief in hand, Dana decides how to spend the rest of the morning. She asks about stalled deals:

```text
@Claude which deals are stuck in stage 3, and how long has each been there?
```

Claude's reply lists the deals stuck in stage 3 and the time each has spent there. Dana included the second clause on purpose. The duration is the part she can act on, because a deal's aging tells her which one to work first.